An observability engineer, Dmitri, is building a dashboard from the traces that Claude Code emits. For each request he wants to chart token usage, the model that answered and the kind of operation.

Claude Code 2.1.331 added that information to the `claude_code.llm_request` trace spans. The new attributes are:

- `gen_ai.usage.*`
- `gen_ai.response.model`
- `gen_ai.operation.name`

Dmitri queries `claude_code.llm_request` spans from version 2.1.331 onward and groups them by these attributes.

One detail affects his arithmetic. The `gen_ai.usage.input_tokens` attribute includes prompt cache tokens. If he added a separate count of prompt cache tokens on top of that value, he would count them twice, so he treats it as a figure that already contains them.